# Incident guide: the grant signing key has leaked

Self-hosted Claude Managed Agents servers sign workload authorization grants (beta) with a signing key. A grant is a short-lived JWT identifying an agent, and an authorization server exchanges it for an OAuth token to an MCP server. Whoever has the key can sign as any agent, and a leaked key stays usable until every authorization server has dropped it.

The response has two parts:

1. Without delay, carry out every leak rule that comes with setting up the issuer. Where those rules refer to receivers, authorization servers count among them.
2. Have each authorization server revoke the tokens of your agents.

Plan for a remaining window of exposure, since a revoked token can continue to work until it expires. Token reuse adds a related delay inside your own deployment. A server keeps using a session's token until expiry approaches, for one hour at most, so that session may not notice a change at the authorization server before then.

A key leak differs from the case in which one agent should lose access. For a single agent, the sequence is to remove the MCP server's entries and toolsets from it and from each subagent that any of its versions lists, have the authorization server refuse them all and revoke their tokens, restart the servers, and revoke any other vault credential for that MCP server where it was issued. That sequence does not make authorization servers drop a key, so a leak calls for the issuer's leak rules.